**Sentry error reports in third-party platform deployments of Claude for M365**

In third-party platform deployments, where the Claude for M365 add-in points at an organization's own cloud, Sentry error reports depend on timing. Once the add-in has loaded the user's sign-in, a report holds only the error type, where in the code it happened, the add-in's version, the Office app with its platform and version, the sign-in type, and the name of the built-in tool that failed. Earlier reports, such as those from the sign-in page, add other failure details, the hosts contacted, the add-in pages visited, and the browser's user agent string.